Reviewing a junior colleague's pull request for a real estate agency's iPhone app, Marek sees code that enters the virtual tour meeting first and attaches its event listeners a few lines later. He wants to know whether the order should be reversed.

It should, according to the Zoom plugin for Claude in the anthropics/knowledge-work-plugins repository. The iOS Join/Start Pattern in its Meeting SDK skill has this guardrail: "Register delegates before initiating meeting transitions."

Delegates are how the iOS app hears about events from the SDK. The pattern's attendee flow ends with the app observing meeting status and user/video delegate events, so it relies on them. Marek's review comment can ask for the delegate registration to move ahead of the join call for attendees and ahead of the start path call for hosts.